**Q: New to this. What do I install, and where does my API key go, before writing a Python research agent with the Claude Agent SDK?**

The Claude Cookbook guide "The one-liner research agent" (published September 12, 2025) uses two packages: the SDK itself and `python-dotenv`, which reads environment variables from a file.

```
pip install -U claude-agent-sdk python-dotenv
```

Put your key in a file named `.env`:

```
ANTHROPIC_API_KEY=your_key_here
```

Then load it at the top of your Python code:

```python
from dotenv import load_dotenv
load_dotenv()
```

The guide expects you to be comfortable with Python fundamentals, including async/await, functions and basic data structures, and to have a basic grasp of agentic patterns.